**Tracing ASM data in both directions**

Two questions can be asked of an Allotrope Simple Model (ASM) file: which raw data produced a given calculated value, and which derived values came from a given piece of raw data. Answering both is called bidirectional traversal, and unique identifiers enable it. Measurements, peaks, regions and calculated values each receive one, named by a consistent pattern such as `INSTRUMENT_TYPE_TEST_ID_N`. The instruction comes from the field classification guide in the instrument-data-to-allotrope skill of the Bio-Research plugin.